**Eighty cases at baseline, sixty later on?**

A developer iterating on a Claude API app ran 80 eval cases for the baseline and now sees that 60 cases per round would fit the budget more comfortably. Skipping 20 cases without telling the user is silent subsetting, which an eval hill-climb rules out. Savings come from levers the user picks in advance, and whichever one is picked, each round of the change-and-rerun loop covers the same cases as the others. This is the loop's same-set default.